**Besides pagination, what differs in Claude's Files API depending on whether I send the `files-api-2025-04-14` beta header? I can't find `expires_at` in my responses.**

The missing field is one of two differences. While you send the header, file objects don't include `expires_at`, the timestamp at which a file expires. Remove the header and the field is always present, with `null` meaning the file has no expiration.

The other difference affects uploads. With `files-api-2025-04-14`, the uploaded file part must have a `Content-Type`. Without the header, `Content-Type` is optional, and the API detects the type if you leave it out.

To start reading expiration times, drop `anthropic-beta: files-api-2025-04-14` from your requests. The Files API is out of beta and works without it.